**A code review catches two more fields in the wrong spot**

A pull request for a sheet-music tutoring app builds its own JSON for `claude-haiku-5-5` on Claude Models on Google Cloud (Google managed), with prompt caching on. It uses Resumable Messages (beta, header `resumption-2026-10-08`), which continues a stopped turn from a resumption token. The author correctly placed `resumption` below `messages`. Each continuation also raises the output limit and adjusts the timeout, and those two keys sit at the top.

The reviewer should ask for both to move. With prompt caching on this platform, `messages` precedes `resumption` and any other top-level field that changes during the turn, in every request body:

```text
messages
resumption
max_tokens
server_timeout_minutes
```

An exception applies to the Python, Go, Java, and PHP SDKs. Code written with those holds `max_tokens` at one value for the whole turn instead of ordering fields.